**Our typed client declares `product` as a required string for Claude Enterprise Analytics API rows. Is that field always filled in?**

Not anymore. On December 22, 2026, three fields in Claude Enterprise cost and usage reports became able to hold `null`: `model`, `product` and `context_window`. The change covers data from November 1, 2026 (UTC) onward, so it reaches back before the announcement date. It applies in both the Claude Enterprise Analytics API and the Usage and Cost Analytics API.

Change your type definitions so that all three fields accept `null`, not only `product`. Also look at any grouping or lookup code keyed on those fields, since it has to cope with a `null` value too.